Shoppers at a plant nursery ask a chat helper whether a shrub suits their region, and the helper should consult a hardiness lookup function first. On Claude Sonnet 4.6 the developer made that call compulsory. Claude Sonnet 5.6 returns a 400 error for forced tool use, so the Messages API request needs another approach.

The substitute has two parts. Send this setting, and state in the prompt when the lookup tool should be used:

```json
"tool_choice": {"type": "auto"}
```

With `auto`, Claude Sonnet 5.6 may still reply directly and skip the tool. The nursery's code therefore needs a branch for responses that contain no tool call.

Thinking, which is always on for Claude Sonnet 5.6, counts toward `max_tokens`. Set an effort level through `output_config.effort` and leave room for thinking. Otherwise the response can stop before the tool call.